# Teaching model choice in a Claude Enterprise organization

Model choice has a direct effect on spend in Claude Enterprise, so admins need both a message for users and a way to deliver it.

## The message

Anthropic's suggested guidance divides work between two model families. Sonnet is for everyday work: it is fast and designed for well-scoped tasks such as writing, analysis and Q&A. Opus is for harder, more complex work, including coding and agentic tasks, and is the choice for a complex multi-step problem or when quality matters more than speed.

A user who can't tell which applies should begin with the organization's default model and switch mid-conversation if the task needs more depth. The Anthropic recommended default depends on the product: chat and the unified Claude experience start on Sonnet, while Claude Code and Claude Cowork start on Opus.

## The delivery

Documentation works only when users go and find it. Organization instructions take a different route. They are standing guidance that an admin injects into every Claude conversation across the organization, in effect a system prompt carrying the team's norms, best practices and guardrails. Because the guidance shows up inside the product at the moment of use, it shifts behavior without adding friction.

For model selection, the instructions can state which model is the default and which workflows need a different one. This complements user education, so nobody has to absorb every rule up front. The same instructions can reference the team's wiki or usage guidelines, which Claude surfaces when relevant. They can also tell Claude to confirm with the user before producing a token-intensive format such as an HTML dashboard, a light check that leaves the capability available.